**Q: We use our own bot as well as Claude, and we want a different number of sign-offs. What can I configure in Agent Approval Check, and what are the defaults?**

Agent Approval Check, in anthropics/claude-code-action, has four main inputs. `required_approvals` is the number of distinct human approvals needed, default `2`. `agent_emails` lists committer emails that mark a commit as agent-authored, default `noreply@anthropic.com`. `agent_logins` lists logins treated as agents, whether PR author or approving reviewer, default `claude[bot],claude-code[bot]`. `excluded_approvers` lists logins whose approvals never count and is empty by default.

```yaml
with:
  required_approvals: 2
  agent_emails: noreply@anthropic.com
  agent_logins: claude[bot],claude-code[bot]
```

The `github_token` input defaults to `${{ github.token }}` and needs `statuses:write` and `pull-requests:write`.